**A prompt that hangs for five minutes**

Daniel, a backend developer, sometimes sends a prompt in Claude Code and sees nothing for about five minutes. He has started cancelling and retyping by hand. His company routes requests through a Claude apps gateway, and occasionally a streaming request gets no answer.

Claude Code has a first-byte deadline for this case. Setting `CLAUDE_STREAM_FIRST_BYTE_TIMEOUT_MS` on developers' machines limits how long the first attempt of a streaming request waits for response headers, so an unanswered request is retried sooner. Without it, that attempt can wait 5 to 6 minutes by default.

```bash
export CLAUDE_STREAM_FIRST_BYTE_TIMEOUT_MS=60000
```

This line sets 60 seconds in Daniel's shell. The variable requires Claude Code v2.1.307 or later on the developer's machine, so he checks his installed version first. He also keeps the value above the gateway's longest time to first byte.